To begin asking a customer to approve a billing connection in the Claude Platform OAuth beta, an app assembles ten authorization parameters: `response_type` (set to `code`), `client_id`, `redirect_uri`, `scope`, `state`, `code_challenge`, `code_challenge_method`, `connection_type`, `connection_auth_target` and `user_profile_id`. The scope is `billing:attribution`, optionally followed by `offline_access`. These travel together with the app's client authentication parameters, and their destination is the pushed authorization request (PAR) endpoint.